To learn whether a discount applied, a horoscope app on `claude-sonnet-5-6` compares token counts across a refused request and its retry, then stores the guess as a flag on the whole conversation. The guess is often wrong.

Claude Platform reports the answer directly. With the fallback credit beta `fallback-credit-2026-07-01`, the response includes a `usage.fallback_credit` object holding the outcome of redeeming the `fallback_credit_token`. The betas `fallback-credit-2026-06-01`, `server-side-fallback-2026-07-01` and `server-side-fallback-2026-06-01` return the token fields on a refusal but not this outcome.

The object describes that one response and nothing else, so the app should record it per response instead of per conversation. Because the app streams, it will see the object twice: first in `message_start`, then again in the final `message_delta`. Both belong to the same response and count as one outcome.